An engineer following a checklist written for the Claude API may look for a key to generate once the Google Cloud Marketplace subscription is active. For the Anthropic organization created during that setup, key creation in the Claude Console isn't possible. Google access tokens authenticate the requests, since Claude Models on Google Cloud (Anthropic managed) doesn't use API keys at all.